A startup founder took a phone call while Claude Code was running in auto mode, where a classifier model reviews actions for her. When she hung up, a prompt she had glimpsed was gone and Claude had moved on without doing that step, which she actually wanted.

After three classifier blocks in a row, Claude Code can show `Claude Code will automatically block this request` with two minutes to answer. When that time runs out, the action is blocked and Claude continues with its work. To let Claude try again, she runs `/permissions`, opens the **Recently blocked** tab, and approves the action there.

She also won't lose the following prompt the same way: outside Code Mode, the next prompt in that run of blocks waits until she answers it.